**Q: I'm new to Claude Code. It's installed on my laptop, so does everything stay offline? Also, I'm usually on a VPN. Is that a problem?**

Claude Code runs locally, but it isn't offline. To interact with the large language model (LLM), it has to send data over the network, and that data includes all of your prompts and all of the model's outputs. The traffic is encrypted in transit with TLS 1.2 or later.

Your VPN is unlikely to get in the way. Claude Code is compatible with most popular VPNs, and also with most popular LLM proxies. "Most" is not "all", so confirm that your particular setup connects.